**I've been writing Elixir for years and I'm wary of plugins that add nothing. What does Claude Code concretely gain when I turn on the Elixir LS plugin?**

Three capabilities become available once the Elixir LS plugin is enabled. Claude Code gains access to real-time compiler diagnostics, to code navigation, and to language-aware analysis. All three are powered by ElixirLS, the Elixir language server that the plugin integrates with Claude Code. The condition is that the plugin is enabled, and the capabilities relate to the file types it supports: `.ex` source files, `.exs` scripts and `.heex` Phoenix templates.